The AfterShip Post-Purchase plugin for Claude, which handles AfterShip shipments and returns through conversation, has matching sets of tools for return allowlists and return blocklists. The allowlist set is `add_return_allowlist`, `list_return_allowlist`, and `remove_return_allowlist`. The blocklist set is `add_return_blocklist`, `list_return_blocklist`, and `remove_return_blocklist`. Each set follows the same add, list, and remove naming pattern.